An MCP client that falls behind on events can simply stop reading: over TCP the connection's flow control slows the server, and over stdio the operating system's pipe buffers do likewise. The server has its own levers. With push delivery it decides how frequently to check the upstream and send events, and with poll delivery it paces the client explicitly through `nextPollMs`. These mechanisms stand in for protocol-level flow control, which the Model Context Protocol Events extension (SEP-3415, created 2026-10-05) does not define.